A total of 1028 input tokens is what Anthropic's sample JPEG and the instruction "Describe this image" come to on `claude-opus-5-6`. To get that estimate in Python, the picture is downloaded, base64-encoded and decoded to a UTF-8 string, then placed next to a text block in the user message's `content` list. Anthropic's Python SDK does the counting with `client.messages.count_tokens`.

```python
import base64
import httpx2

image_url = "https://platform.claude.com/docs/images/vision-example.jpg"
image_data = base64.standard_b64encode(httpx2.get(image_url).content).decode("utf-8")

content = [
    {
        "type": "image",
        "source": {"type": "base64", "media_type": "image/jpeg", "data": image_data},
    },
    {"type": "text", "text": "Describe this image"},
]

client = anthropic.Anthropic()
response = client.messages.count_tokens(
    model="claude-opus-5-6",
    messages=[{"role": "user", "content": content}],
)
print(response.json())  # { "input_tokens": 1028 }
```